An engineer deletes a Slack channel's resource block from a Claude Tag Terraform configuration, and the plan fails before anything is removed. Nobody had to opt in to that safeguard: every `anthropic_beta_claude_tag_slack_channel` resource has it by default, whether Terraform set the channel up or imported it. A `removed` block or `terraform state rm` would have gone through, since the safeguard covers neither. What stopped the plan is the resource argument `deletion_protection`, which blocks destroying the channel while it equals `true`. Claude Tag's API is a beta limited to Claude Enterprise organizations.